A 400 error on Claude Opus 5 after raising effort to `xhigh` or `max` can come from an incompatible pairing, since the model does support those levels. Thinking may be switched off only at effort `high` or lower. Removing the `thinking` field, or setting its type to `adaptive`, gives adaptive thinking, whose raw tokens Opus 5 never returns. The Claude API setting that conflicts with the top two levels is:

```json
"thinking": {"type": "disabled"}
```